A broken continuous integration (CI) run at Anthropic goes first to Claude Tag, which serves as first responder for CI/CD failures. The risk that automated code review itself introduces is treated as a distinct kind and handled with several gates and with agents that keep separate context windows. People remain involved, though their position in the lifecycle can vary with the codebase. Jason Clinton, Anthropic's Deputy CISO, presents this treatment of automated review as his enduring principle for the Test (CI) stage in his July 2026 article on the AI-native software development lifecycle.